A handover script for a ferry-timetable app has two steps: take the admin role away from the outgoing maintainer, then give it to the incoming one. It stops at step one, because the outgoing maintainer is the only admin of the Claude Console organization.

The Admin API rejects any request that would leave an organization without an admin. It answers with a 400, and `error.details.error_code` holds `cannot_remove_last_rbac_role`. Removing the only admin outright meets the same error.

Swapping the order solves it:

1. Give the incoming maintainer the admin role with `POST /v1/organizations/users/{user_id}`.
2. Change the outgoing maintainer's role with the same request, or remove them with `DELETE /v1/organizations/users/{user_id}`.

Both steps manage admins, so they need a credential that is allowed to, such as the access token an admin gets by signing in with the `ant` CLI.